Cross-session messaging in Claude Code began reporting two kinds of delivery failure in version 2.1.238. Sending to a session on the same machine that refuses inbound messages now reports "refused" to the sender instead of a silent success. One setting that causes such a refusal is:

```
crossSessionInbound: "refuse"
```

Separately, a session whose inbox drops messages because of a rate limit or a full queue now tells the sending session.